**`tools: {}` in a two-way Claude Code channel**

`tools: {}` is the capability that turns on tool discovery, telling Claude Code that a channel server offers tools. A channel is an MCP server that pushes events into a Claude Code session (research preview), and a two-way channel also lets Claude send messages back through a reply tool. The entry goes in the `capabilities` of the `Server` constructor from `@modelcontextprotocol/sdk`, next to the `claude/channel` capability, so both are declared. In TypeScript:

```ts
capabilities: {
  experimental: { 'claude/channel': {} },
  tools: {},  // enables tool discovery
},
```